**Q: In a bash script, how do I grab an agent from the Claude Managed Agents list and then look up its versions with `ant`?**

Capture an ID from the first `ant` CLI command in a shell variable, then hand it to the second:

```bash
FIRST_AGENT=$(ant beta:agents list --transform id --raw-output | head -1)

ant beta:agents:versions list --agent-id "$FIRST_AGENT" --format jsonl
```

In the first line, `--transform id --raw-output` makes `ant beta:agents list` print one unquoted ID per line, and `head -1` keeps the first of them. In the second, `ant beta:agents:versions list` receives that ID through `--agent-id` and lists the versions of that agent, with `--format jsonl` as the output format.